**My research bot on the Claude API searches the web and then runs code on what it finds. I figured I'm paying for code runtime on top of everything else. Am I?**

Not if the request includes `web_search_20260209` (or later) or `web_fetch_20260209` (or later). With either of those web search or web fetch tool versions in your API request, calls to the code execution tool carry no charges beyond standard input and output token costs.

Check the version in your tool's name, since the free treatment is tied to those versions. It covers code execution only: web search on the Claude API still costs $10 USD per 1,000 searches, while web fetch has no charge beyond tokens. Without these tools, code execution is billed by execution time.